A 429 Too Many Requests response and a connection that was never established have one thing in common: the Claude API did not process the request. That makes them safe to repeat without creating a duplicate, and they are the only failures that the Anthropic Go SDK retries for certain create methods. Any other failure is returned after the first attempt, and an `x-should-retry: true` header doesn't change that. `client.Beta.Agents.New()` is an example of a method under this rule.